# Worked example: what a Managed Agents session accepts, state by state

A developer drives a Claude Managed Agents session from Python. The agent has a custom tool, whose results the client supplies, and the session has a budget but no async tools.

**1. Two messages in a row.** The developer sends a `user.message` and, with the session still `running`, sends another. Both are accepted. Events sent to a `running` or `idle` session queue up and are handled in the order sent, so waiting for a response is unnecessary.

**2. A tool call.** The session emits `agent.custom_tool_use` and stops with `stop_reason: requires_action`. A third `user.message` now fails with a 400, because a session waiting on the client admits settle events only, and this one lacks the async tools that would allow the message. The right reply is `user.custom_tool_result`. For a call with `evaluated_permission` set to `ask`, the reply would be `user.tool_confirmation`.

**3. A dropped stream.** Suppose the event stream had failed with that call unresolved. Reconnecting without resolving it leaves the session deadlocked, and the same goes for a pending `agent.tool_use` or `agent.mcp_tool_use`. The client recovers by opening the stream, fetching the event list and deduping by event ID.

**4. A timeout that never fires.** The developer's first version read events over raw HTTP with `httpx.Timeout(n)` and assumed it capped total time. It is a per-chunk read timeout, like `timeout=(c, r)` in `requests`, and restarts with every byte, so a trickling connection can block with no end. The revision uses the SDK's `sessions.events.stream()` and `sessions.events.list()`. A raw polling loop would need its own `time.monotonic()` check and an explicit exit.

**5. The budget.** Later the session pauses with `budget_reached`, the second state limited to settle events. The developer changes the budget and the session resumes. Removing the budget would also have worked.